**`Couldn't load sessions from the host.`**

`Couldn't load sessions from the host.` is what `/resume` shows in a Claude Desktop SSH remote session when the connection is down or the host gave no usable answer. The first response is for the user to select **Try again**. If the message returns, the administrator checks the log, and also checks that any launcher answers correctly and in time.